**Can Claude be given a different name or picture in Slack?**

An organization that wants its Slack assistant to carry a company name or logo won't find a control for it in Claude Tag. Neither renaming nor rebranding is available as a setting. Whichever workspace a member is in, the Claude app appears with an identical name, an identical @-handle and an identical avatar.